Inspecting what a tool received and returned, token usage, or status events in a Claude Managed Agents session takes one toggle in the terminal: Ctrl+O. Launching with `-v` (long form `--verbose`) displays that information from the start. To reread earlier output, move with Page Up and Page Down; live following pauses once you scroll up and returns when you press End. All of these controls are part of `ant beta:sessions connect` in ant CLI 1.32.0 or later.